An owner may use a business tool that Anthropic's small-business plugin does not list among its connector categories. Such a tool can still be reached: the connector directory is checked first, and Zapier provides the connection if that check does not turn it up. The route that does this is called `build-connector`. The plugin's connector-neutrality rule gives the newly connected tool equal standing with the others in its category.